Audio should not be started on a virtual microphone that failed to register, so the Zoom plugin's "Send Raw Audio" example for the Windows Video SDK checks a status code first. It compares a `ZoomVideoSDKErrors` value with `ZoomVideoSDKErrors_Success`; on a mismatch it prints the error and returns before `startAudio()` is reached.

```cpp
if (err != ZoomVideoSDKErrors_Success) {
    std::cout << "setExternalAudioSource failed: " << err << std::endl;
    return;
}
audioHelper->startAudio();
```

The `err` value comes from the method that sets the virtual mic as the audio source, `IZoomVideoSDKAudioHelper::setExternalAudioSource()`.